**My extraction pipeline defines a dummy tool and forces it, purely to get valid JSON out. What's the Claude Fable 5.2 equivalent?**

Use JSON outputs, and drop the dummy tool. Claude Fable 5.2 returns a 400 error for forced tool choice, and JSON outputs are the replacement when schema-valid JSON was your only reason for forcing.

If you have real tools that you used to force, the pattern has three parts: leave `tool_choice` at `auto`, name the tool in your instruction, and set `strict: true` on the tool so the call matches your schema.

One exception covers both approaches. In organizations with customer-managed encryption keys, neither strict tool use nor JSON outputs is available for Claude Fable 5.2. There, keep `auto` plus the instruction and validate in your own code.